**`work.poll` and `work.stats` (Anthropic Python SDK, beta)**

`client.beta.environments.work.poll(environment_id, **params)` in the Anthropic Python SDK issues GET `/v1/environments/{environment_id}/work/poll`. Its return type is `Optional[BetaSelfHostedWork]`, which means that the caller receives either a work item or `None` and has to handle both. The sibling method `client.beta.environments.work.stats(environment_id)` takes only the environment ID, issues GET `/v1/environments/{environment_id}/work/stats`, and returns a `BetaSelfHostedWorkQueueStats` object. Both belong to the SDK's beta namespace.

```python
# client: Anthropic Python SDK client; params: request parameters
work = client.beta.environments.work.poll(environment_id, **params)
if work is not None:
    print(work)

stats = client.beta.environments.work.stats(environment_id)
```